**`task_budget` can occasionally be exceeded**

`task_budget` in the Claude Messages API (beta header `task-budgets-2026-03-13`) shows the model a countdown of tokens for its agentic loop. The number is a soft hint. A supported model such as Claude Fable 5.2 might now and then go past it when it is in the middle of an action and interrupting would be more disruptive than completing it. For that reason the setting, used by itself, offers no guaranteed ceiling on cost or latency. The limit that is actually enforced on output is `max_tokens`, per request.